Not wanting to clutter a team channel, Hana, a newly appointed admin at an architecture firm, tests Claude's new AWS access in a private direct message with `@Claude`. The request fails with HTTP 403 and a reason that starts with `request blocked: federated connections work only in agent sessions`. She begins rechecking her IAM settings.

The cause is where she tested. Claude Tag's federated connections, which include AWS roles that Claude signs in to with a short-lived identity token, work only in agent sessions, such as a Slack channel. An agent is Claude's identity in one Slack channel. Her direct message is a personal session, which runs under a person's own account, so a test from there won't work.

Hana should start a new thread in a Slack channel where the role's connection applies and repeat the test there.